**Default workspace: keep it unarchived**

A Linked billing app's default workspace (`connection_token_workspace_id`) is where requests made with customers' own OAuth access tokens run. From the moment a customer is linked, do not archive it. Archiving revokes every OAuth token that runs in that workspace, and the action can't be undone. The warning applies to OAuth apps using Linked billing, the Claude Platform beta in which customers pay for Claude usage through their own organization.